**Q: We have a certificate on one of our MCP tunnels that we'd like to retire. How does the Claude API's organization endpoint handle archiving it?**

Archiving has its own operation, Archive Tunnel Certificate, in the Claude API's beta organization Tunnel Certificates endpoints. It is a POST to the certificate's path with `/archive` on the end:

```
POST /v1/organizations/tunnels/{tunnel_id}/certificates/{certificate_id}/archive
```

Two placeholders need values: `{tunnel_id}` for the tunnel and `{certificate_id}` for the certificate being archived. Without the `/archive` suffix, that path is the one Get Tunnel Certificate uses with GET. Archive Tunnel Certificate is marked deprecated, and so are the other three Tunnel Certificates operations, which create, list and get certificates.